The call-prep skill in the Common Room plugin writes nothing to Common Room after a call without the seller's approval. It proposes updates grouped by record and takes one approval per group. Once the approved updates are written, it reports what was written and anything rejected, with the reason. It then offers a follow-up email through the compose-outreach skill, or adding the attendees to a segment.